**`next_page` in List Events responses**

`next_page` is the pagination cursor in responses from List Events, the Claude Managed Agents beta endpoint that returns a session's events. The value is opaque, so a client passes it back as received. Sending it as the `page` query parameter fetches the next page of events. When there are no more results, `next_page` is null.

```json
"next_page": "page_MjAyNS0wNS0xNFQwMDowMDowMFo="
```